**One retention period for everything in a session?**

*Filling in an inventory of what Claude Managed Agents stores. Can I put a single "30 days" against all of it?*

No. The 30 days covers only one resource in the Managed Agents beta, so give each its own row:

| Resource | How long it is kept |
| --- | --- |
| Session history | Until you delete the session; archiving keeps it |
| Sandbox state | 30 days after the sandbox is created |
| Files the session produced | Deleted with the session |
| Uploaded files, memory stores, vaults | Remain after the session is deleted |

Items in the last row need their own deletion step. Files the session produced work the opposite way, so download the ones you want before you delete the session.